**Limiting the useful life of a credential on an SSH host**

Restricting how long a credential remains usable on a host for Claude Desktop SSH remote sessions calls for a credential with its own expiry. Stopping the Claude Code engines after a stretch without a connection doesn't achieve this, since any program running under the SSH user's account may live past that cutoff. For that reason, the no-connection time limit shouldn't be treated as a security boundary.